A dog-grooming salon's booking site is about to gain a button for logging in with a Claude account. Its developer dislikes the idea of every login parameter riding along in a long redirect link.

Sign in with Claude, a beta service whose endpoints and behavior can change, lets an authorization start in either of two ways. The values can go into the authorization URL, or the back end can make a pushed authorization request (PAR). PAR suits this developer. Her back end sends the values to `auth.claude.com` with its client assertion and gets a short-lived `request_uri` back, so the browser carries only that reference and the client ID. A public client omits the assertion.

One case calls for the URL route: when a desktop or mobile app of a confidential client starts the sign-in itself, the app holds no client assertion, which PAR would need.